# Briefing: The Skills the `zoom-general` Router Can Name

**What it is.** The partner-built Zoom plugin in Anthropic's knowledge-work-plugins GitHub repository ships a reference implementation, in TypeScript, of how `zoom-general` hands a complex developer query to specialized skills. It targets Node.js 18+ with TypeScript 5+. Given a free-form prompt, it produces a deterministic handoff contract naming a primary skill, chained skills, a rationale and any required follow-up questions.

**The vocabulary.** Every destination is a member of the `SkillId` type, which has 22 values:

```ts
export type SkillId =
 | 'zoom-general' | 'zoom-rest-api' | 'zoom-mcp' | 'zoom-mcp/whiteboard'
 | 'zoom-webhooks' | 'zoom-websockets' | 'zoom-meeting-sdk' | 'zoom-meeting-sdk-web'
 | 'zoom-meeting-sdk-web-component-view' | 'zoom-video-sdk' | 'zoom-video-sdk-web'
 | 'zoom-apps-sdk' | 'zoom-rtms' | 'zoom-team-chat' | 'contact-center'
 | 'virtual-agent' | 'phone' | 'rivet-sdk' | 'probe-sdk' | 'zoom-ui-toolkit'
 | 'zoom-cobrowse-sdk' | 'zoom-oauth';
```

**Precedence.** Signals are boolean flags set by keywords in the prompt. Once meeting and video SDK signals are ruled out, the first matching entry in this list becomes the primary skill:

1. `virtual-agent`
2. `contact-center`
3. `zoom-apps-sdk`
4. `zoom-rtms`
5. `zoom-team-chat`
6. `phone`
7. `zoom-cobrowse-sdk`
8. `zoom-ui-toolkit`
9. `probe-sdk`
10. `zoom-websockets`
11. `zoom-webhooks`
12. `zoom-mcp/whiteboard`
13. `zoom-mcp`
14. `zoom-rest-api`
15. `zoom-oauth`

**When nothing matches.** The router keeps `zoom-general` as primary and adds a question to the `needsClarification` array: "Do you need SDK embed behavior, API resource automation, or event ingestion?" The only other case that produces a question is a prompt where the MCP and REST signals both fire, and there the router asks "Do you want deterministic REST API automation, AI-agent MCP tooling, or a hybrid of both?"